**Q: We sell an MCP gateway aimed at big organizations. Would the MCP Enterprise Interest Group be a good place to walk people through how our product solves their problems?**

It wouldn't. Product-specific and vendor-specific solutions are out of scope for the Model Context Protocol (MCP) Enterprise Interest Group. Its discussions have to stay vendor-neutral and concentrate on protocol-level patterns, so product pitches and vendor marketing don't belong there. People who work for vendors can still take part, as practitioners who share deployment experience and requirements. If building your gateway showed you something that the protocol itself doesn't address, present that gap in terms that apply regardless of whose product is deployed.